The `web_tools` block in the YAML settings file of a self-hosted Claude Managed Agents server controls whether `web_search` and `web_fetch` are available. Confirm first that your inference provider supports the web tools you need. Then add this and apply the change:

```yaml
web_tools:
  enabled: true
```

With the tools on, search queries and fetched URLs can carry session text to the provider's search service and to the sites that agents read.